**Q: Jamf is a software company, so I figured it built its own company-wide AI tool on an API. Is that what happened?**

A: For the general workforce, no: Jamf chose Claude Enterprise. Anthropic's case study says Jamf evaluated several enterprise AI platforms on model quality, data privacy, administrative controls, cost and ease of adoption. Building on an API would have required engineering resources and produced a tool primarily accessible to technical users. Claude Enterprise instead gave Jamf a secure, immediately deployable interface that any employee could use on day one, with enterprise-grade controls that met Jamf's SOC 2 and ISO-27001 compliance posture. Jamf does use an API separately, through Claude on Amazon Bedrock, for embedded automation.